Parallel threads are the part of a redesigned Claude Code project that carries out the request after Claude has scoped it. These threads open pull requests and run the user's tests. Claude then reviews what comes back from them and assembles the result. Anthropic made the redesigned projects available in beta on September 17, 2026 for select Pro and Max Claude Code users.